Adspirer Search Ads autonomously runs search campaigns on Google Ads and Microsoft Advertising (Bing Ads), but the user sets the strategy and approves the moves. New campaigns start paused. The plugin's Claude marketplace listing puts it this way: "You set the strategy and approve the moves — new campaigns start paused, so nothing goes live without you."